**The `thread` parameter and prompt caching**

The `thread` parameter of the Claude Messages API (beta header `message-threads-2026-08-12`) keeps a conversation on the server for a short time, so later requests carry only the new messages and the previous response `id`. It does not turn on prompt caching. Caching on a thread follows the same rules as caching on an ordinary request: the developer decides where the cache breakpoints go and marks them with `cache_control`, either at the top level of the request or on individual blocks.